**Q: I heard Claude Fable 5 found a hole in Base44's own testing. What was missing, and why did it matter?**

The missing check was cache hits. While Claude Fable 5 was rebuilding the system prompt for Base44, the vibe-coding platform, it flagged that the team's evals (its tests for evaluating model output) weren't testing for them. According to Anthropic's July 2026 customer story, the gap mattered because a prompt change can break the cache, and at the scale of millions of users a broken cache drives up cost. The job underway was itself a prompt change. Claude Fable 5 raised the blind spot and also corrected it.